**Q: Is Claude Code's Code Mode enabled with a command-line flag after `claude`? I can't remember the syntax.**

The launch command that Anthropic published uses an environment variable, not a flag. You set `CLAUDE_CODE_EXPERIMENTAL_CODE_MODE` to `1` in front of the `claude` command:

```
CLAUDE_CODE_EXPERIMENTAL_CODE_MODE=1 claude
```

This starts Claude Code with Code Mode on. Code Mode is the experimental feature in which Claude merges related tool calls into one piece of JavaScript. Anthropic's changelog gave this command on November 23, 2026, for terminal sessions on Amazon Bedrock, Google Cloud's Agent Platform, Microsoft Foundry, and Claude Platform on AWS. Before running it, update Claude Code to version 2.1.331 or later and check the requirements.